Before writing any logic, the developer of a school-bus route planner sketches a small C# class with two jobs: send a file up to Claude and fetch a file back by its identifier. The signatures are still blank.

The Claude Files API supplies both operations under `client.Files`. `Upload` takes a `FileUploadParams` and returns a `FileMetadata`. `Download` takes a file ID string and returns an `HttpResponse`. Each call is awaited.

```csharp
using System.IO;
using Anthropic;
using Anthropic.Models.Files;

AnthropicClient client = new();

FileMetadata meta = await client.Files.Upload(new FileUploadParams
{
    File = File.OpenRead("doc.pdf"),
});

using var download = await client.Files.Download("file_011CNha8iCJcU1wXNR6q4V8w");
```

The Files API types live in the `Anthropic.Models.Files` namespace. The API is out of beta, so neither call needs a beta header on Anthropic C# SDK 12.41.0 or later.